A value of `"96000.000000"` in a Claude Enterprise cost row means $960.00 USD, not ninety-six thousand dollars, and `"86400.000000"` likewise means $864.00 USD. The figures arrive as strings with a decimal part, and their unit is the cent. This format applies to both amounts, `amount` and `list_amount`, in the `cost` object of beta project and project tag reports from the Usage and Cost Analytics API.